Organizations that pass one of Anthropic's verification programs, such as the Cyber Verification Program, can be offered a model that unverified organizations cannot use. The route in is either an application to whichever program matches the use case or a conversation with the organization's account team at Anthropic, AWS, or Google Cloud. The model is Claude Mythos 5.1, which matches Claude Fable 5.1 in capabilities, in specifications and in price.